Per-workspace cache isolation applies to Claude prompt caching on the Claude API, Claude Platform on AWS and Microsoft Foundry. Under it, a prompt sent from several workspaces writes a separate entry in each one and reads only that workspace's entry, even when the bytes are identical. The effect resembles a badly designed prompt, since the hit rate falls. Check how traffic is distributed among workspaces before rewriting the prompt.